**Seeing scope and cost before a cloud review starts**

In an interactive terminal session, Claude Code lets you see what a cloud review will cover, and either how many free runs remain or what it is estimated to cost, before anything launches. When the target is a branch, the scope lists how many files and lines are involved. Accepting sends the work to the background, and the session remains usable. This prompt is the confirmation dialog for ultrareview, the research preview feature behind `/code-review ultra`.